# If-then rules for placing EFS data

These rules apply to Enterprise Frontier Safeguards (EFS), which is in beta. "Your bucket" means customer-owned storage in your own cloud account. Sealed Safety Data is prompts, responses, and model reasoning encrypted in Anthropic's format, and a Transcript is a readable copy of a prompt and response.

**Rules about what goes where**

- If the workspace is on Claude Platform, then Sealed Safety Data must go to your bucket, and you decide whether Transcripts and Safety Cases join it.
- If the workspace is on Claude Models on Google Cloud (Anthropic managed), then that choice disappears. Your bucket is required for all three: Sealed Safety Data, Transcripts, and Safety Cases.
- If you are reusing a Claude Platform plan that kept Transcripts out of your bucket, then revise it before applying it to Claude Models on Google Cloud (Anthropic managed).

**Rules about Safety Cases**

- If an item is a Safety Case, a Safety Notice, or a Safety Case Response from your side, then it belongs to the Safety Correspondence category.
- If you need prompts and responses, then look elsewhere, because Safety Correspondence never carries them.
- If a Safety Case exists, then your team is the one that reviews it.

**Rules about setup**

- If you use Claude Platform on AWS or Claude Models on Google Cloud (Anthropic managed), then you select the storage and key while turning on EFS for the workspace.
- If you use Claude Platform and prefer code, then the Admin API can register, activate, and attach your bucket.
- If you take the Admin API route, then still plan a visit to the Claude Console, which supplies the setup file.